**Routines: the earlier name for Claude Code cloud scheduled tasks**

"Routines" is the former name of cloud scheduled tasks, the Claude Code research preview feature that runs a saved prompt, repositories and connectors automatically in the cloud. The old word survives in several user-facing places. The web address for managing tasks is still `claude.ai/code/routines`. In the CLI, `/routines` works as an alias for `/schedule`. Some versions of the Desktop app, when used with a third-party provider, also keep the **Routines** sidebar entry, the **New routine** button, and other labels with the earlier name.